**Q: Before I try it with my engineering team, what does the document produced by `/design-handoff` actually look like?**

The `design-handoff` skill in the design plugin of Anthropic's anthropics/knowledge-work-plugins repository defines a Markdown template headed `## Handoff Spec: [Feature/Screen Name]`. It has nine sections, in this order:

- Overview
- Layout
- Design Tokens Used, a table of token, value and usage
- Components, a table of component, variant, props and notes
- States and Interactions, a table of element, state and behavior
- Responsive Behavior
- Edge Cases
- Animation / Motion, a table of element, trigger, animation, duration and easing
- Accessibility Notes

Overview explains what the screen or feature does and the user context, while Layout describes the grid system, breakpoints and responsive behavior.